A long thread contains plenty of back-and-forth, but a decision log entry needs only the outcome, who owns what, and which questions are unanswered. To have Claude Cowork drop the deliberation and report just those items, word the request around the result of the discussion. The suggested thread-to-decision prompt does this by asking Claude for what was "actually decided".